**A private key for the OAuth 2.0 JWT bearer flow in Claude Tag**

Some services authenticate with a private key through the OAuth 2.0 JWT bearer flow, and a Claude Tag bundle can hold such a key for Claude. Four values describe it: the key in `private_key`, sent as a JSON string, plus `token_endpoint`, `issuer` and `audience`. If needed, `subject`, `scope` and `jwt_lifetime_seconds` can be supplied as well. All of them belong inside `auth` when adding a credential with the Claude Tag API, in beta on the Claude Enterprise plan, and the matching `auth.type` is `oauth2_jwt_bearer`.